Suppose Anthropic emails you about a saved login in Claude and the activity isn't yours. Three actions address it. Make Claude ask before using logins set to "Always allow" by going to Settings > Account and selecting "Log out of all devices." Take the affected login out of your list with "Remove." Finally, set a new password on the website itself. This response applies to saved logins, the beta feature for Claude's website sign-ins that US Pro, Max, and Ultra plans are getting gradually.